**Context editing on a request that carries a token**

Context editing follows a narrower rule on the Claude API when a request sends back a Resumable Messages token of type `available`, the kind returned when a turn pauses. The request applies the earlier edits again. New edits are held back unless a server tool result has come first. Resumable Messages is a beta feature and uses the `resumption-2026-10-08` header.